The gotchas file of the smb-onboard skill in Anthropic's Small Business plugin includes a sample business profile, the draft that Claude shows an owner before saving. It has nine fields, filled in here with the file's example data:

```
Business: Lakewood Hardware — retail hardware store
Size: 4 people (including owner)
Top headaches: cash flow gaps · slow-paying contractors · scheduling part-timers
Connected tools: QuickBooks, Gmail
Country: US
Currency: USD
Financial year end: 31 December
Weekly cadence: weekly check-in every Monday
Onboarded: 2026-04-23
```

The values illustrate the format for one example business.